**I have the signing secret for my Managed Agents webhooks. Should I paste it into my Java handler somewhere?**

That isn't needed if the client comes from `fromEnv()`. Put the secret in the environment variable `ANTHROPIC_WEBHOOK_SIGNING_KEY`. A client that the Anthropic Java SDK builds with `fromEnv()` reads it from there when verifying Claude Managed Agents webhooks, so `UnwrapWebhookParams` can be built from just the body and the headers:

```java
var client = AnthropicOkHttpClient.fromEnv(); // reads ANTHROPIC_WEBHOOK_SIGNING_KEY

var webhookEvent = client.beta().webhooks().unwrap(UnwrapWebhookParams.builder()
    .body(rawBody)
    .headers(Headers.builder().putAll(requestHeaders).build())
    .build());
```

Here `rawBody` is the request body as received and `requestHeaders` is a `Map<String, List<String>>`. The beta `unwrap` call throws `AnthropicWebhookException` if verification fails.